The database schema for a fantasy-football league helper has one column for the answer and one for its source. That design assumes every reply about the league constitution is a single string backed by a single passage. A question such as "Can I trade after week ten, and who approves it?" involves two separate points.

With citations enabled in the Claude API, a response might include multiple text blocks. Each text block can contain a claim that Claude makes and a list of citations supporting it, and every citation references a specific location in a source document.

The code should walk through all the text blocks in order and keep each block's text together with its own citation list. Storage needs the same shape: many blocks per answer and possibly several citations per block.